**Enabling SharedArrayBuffer on a host with no custom headers**

A Zoom Meeting SDK Web app can get SharedArrayBuffer (shared memory in JavaScript) even where the host offers no control over HTTP headers. Three steps are involved. First, fetch `coi-serviceworker.js` from the gzuidhof/coi-serviceworker project on GitHub. Second, put the file at the root of the repository. Third, load it in the HTML ahead of other scripts:

```html
<script src="coi-serviceworker.js"></script>
```

The Zoom plugin's guide calls this the Service Worker method and prescribes it for GitHub Pages, a host that lacks custom header support.